# From download to first run: a timeline for the Zoom Meeting SDK for Windows

The Zoom plugin in Anthropic's knowledge-work-plugins repository is partner-built, and its Windows Meeting SDK skill describes how a C++ developer gets from an archive to a running app. The milestones below are in working order.

**At the start**, the developer visits the Zoom Marketplace at marketplace.zoom.us, downloads `zoom-meeting-sdk-windows_x86_64-{version}.zip`, and extracts it.

**Next**, vcpkg supplies the third-party libraries. The repository `https://github.com/Microsoft/vcpkg.git` is cloned into `C:\vcpkg`. From there the developer runs `.\bootstrap-vcpkg.bat` and `.\vcpkg integrate install`, followed by `.\vcpkg install jsoncpp:x64-windows` and `.\vcpkg install curl:x64-windows`.

**In the project properties**, Visual Studio is told where the headers live. C/C++ → General → Additional Include Directories receives three paths. One is the SDK's own header folder, `$(SolutionDir)SDK\$(PlatformTarget)\h`. The other two belong to the packages just installed: `C:\vcpkg\packages\jsoncpp_x64-windows\include` and `C:\vcpkg\packages\curl_x64-windows\include`.

**While writing code**, the order of two SDK component headers matters. The audio interface has to come before the participants controller interface, or the skill says build errors follow:

```cpp
#include <meeting_service_components/meeting_audio_interface.h>  // BEFORE participants!
#include <meeting_service_components/meeting_participants_ctrl_interface.h>
```

**At build time**, the developer picks the x64 or x86 configuration and presses F5, which builds and runs the solution. A post-build event, set up in the project beforehand, places the SDK's DLLs in the output folder:

```cmd
xcopy /Y /D "$(SolutionDir)SDK\$(PlatformTarget)\bin\*.*" "$(OutDir)"
```